Send the request, then start listening: that order felt natural to the developer of an orchard's harvest-log summarizer. In testing, though, the Java log occasionally lacks the earliest things that the agent did.

The event stream of a Claude Managed Agents session delivers only events that happen after the stream opens. Anything the agent emits between the send and the open never appears on it. Reversing the two calls closes that gap, so `streamStreaming(session.id())` comes first and the `BetaManagedAgentsUserMessageEventParams`, built with `.addTextContent("...")`, is sent second:

```java
try (var stream = client.beta().sessions().events().streamStreaming(session.id())) {
    client.beta().sessions().events().send(session.id(), EventSendParams.builder()
        .addEvent(BetaManagedAgentsUserMessageEventParams.builder()
            .addTextContent("Summarize this week's picking totals")
            .build())
        .build());

    for (var event : stream) {
        // handle events
    }
}
```

Looping over `stream` directly like this works from Java SDK 3.3.0 onward.